Context compaction, reported by `agent.thread_context_compacted`, can cost a Claude Managed Agents (beta) agent its dynamic workflow, the plan it wrote for a workflow run. The agent prints a workflow from its own context, so after this event has occurred on the primary thread it may no longer have the text. Loss is possible, not certain. Running the work again is never the remedy, because every new run has a new workflow. When the text is gone, the run's events and threads are what remains to work from.